**Q: We don't have a lawyer. The termination-review skill only points people to US state bars, right?**

No, it covers several countries. For a non-lawyer who needs an attorney, solicitor, barrister or other authorised legal professional, the termination-review skill in Anthropic's employment-legal plugin says to contact the professional regulator for a referral service. It names the state bar in the US, the SRA or Bar Standards Board in England & Wales, and the Law Society in Scotland, Northern Ireland, Ireland, Canada or Australia. Users elsewhere are told to contact their jurisdiction's equivalent body. This advice appears in the skill's consequential-action gate, the check that runs before a "Go" recommendation when the user's configured Role is Non-lawyer.